One request to `GET /v1/organizations/analytics/summaries` (Get Activity Summaries in the Claude API, for Claude Enterprise organizations with a `read:analytics` key) currently returns every day of the requested range in the `data` array. No second page has to be fetched. The response still carries a pagination slot that can hold an opaque string cursor or null, and at present it is null on every response. That slot is `next_page`, so there is never a cursor to send in the `page` query parameter.